Every piece of setup for a sports-statistics commentary service lives in scripts, and its developer was considering a browser macro to click through the screens that register her Azure key with Claude. She doesn't need one. On Claude Platform, adding a customer-managed encryption key (CMEK) from Azure Key Vault and attaching it to a workspace can be scripted with the Admin API instead of done by hand.

The manual route remains available in the Claude Console, on the Data retention page under **Encryption keys**: add the key, click **Verify**, then attach it to a workspace. Adding the key calls for the vault URI, the key name and the tenant ID. Before she automates the attach step, she should know that attaching a key can't be undone: it can't be removed from the workspace or replaced.